**Deciding whether a server belongs on your machine**

The cheapest way to limit the damage that third-party code can do is to avoid running it on your computer at all. Before installing anything, ask what it actually needs from the machine. Access to the working tree, control of a locally installed tool, or a connection to hardware are real reasons. Talking to a service on the internet is not, since that works no better from a laptop. This question is the first test for any Model Context Protocol (MCP) server offered as a local process: if it merely fronts a remote API, a local install brings exposure and no benefit.